**Q: NetDocuments plugin in the Claude marketplace: just two tools, one to look things up and one to pull them in?**

Yes. The marketplace listing for the NetDocuments plugin shows exactly two entries under its Tools heading: `search` and `fetch`. Those names line up with the listing's summary of the plugin, which says that it lets you search and retrieve documents from your NetDocuments repository directly from Claude. The other uses that the listing advertises, namely asking questions, generating playbooks and drafting new documents based on your precedents, do not appear as tools of their own. The tool list for the NetDocuments plugin consists of `search` and `fetch` alone.